**Can an MCP client stop a request that's already running, or does it just have to wait?**

It can ask for the request to stop. The Model Context Protocol (MCP) specification, version 2026-07-28, supports cancellation of in-progress requests as an optional capability, carried by notification messages. A client SHOULD send a cancellation notification to indicate that a request it issued earlier should be terminated.

How the client signals this depends on the transport. On stdio, it sends a `notifications/cancelled` notification that references the request ID. On Streamable HTTP, it closes the request's SSE response stream, and no notification is needed. Cancellation can come too late: a server MAY ignore a cancellation notification when processing has already finished or the request cannot be cancelled.